**Case note: diagnostics, and rules that tools could carry**

Among the verdicts from the 2026-10-08 audit of the support-desk example in anthropics/single-agent-loop-kit, diagnostics is the one held with medium confidence. All the others are high. The verdict is "as-tool", which means the subagent is called as a tool instead of being folded into the main agent.

The reason lies in the gap between what it reads and what it returns. Traces show a median of 31,164 input tokens per call, roughly 31k. The input is a 900-line log where about 7 lines matter, and the output is a five-sentence answer produced from one brief.

This verdict affects which orchestration code survives. As subagents fold, the plan removes the `delegate` tool with its enum of specialists, the router's rules about routing order, and the step that builds the final reply from subagent summaries through brief/summary hops. `run_subagent` and the per-agent loop are on the same list with one exception: they stay only for diagnostics as a tool.

The diagnostics prompt includes the rule "WARN lines are informational, ERR lines matter". The plan classes this as a filter rule that could live in the log tool. Among its open questions for owners, it asks whether `fetch_device_logs` could return only ERR/WARN lines or search the log, in which case diagnostics may be a fold with a better tool.

A similar suggestion applies to the account subagent. Its rule "never print a full street address" governs output, and the plan proposes considering a tool that returns a masked address so that it cannot leak. The plan also noted that none of the 12 golden eval tasks checked that a full street address stays out of the reply.